A Claude Managed Agents (beta) session may stop at a tool call and wait for approval. Handling that pause falls to the application, inside the loop where it streams session events, which responds with an answer such as `allow` or `deny`. This pausing behavior comes from the `auto` permission policy. Java developers set it through the `BetaManagedAgentsAutoPolicy` class, available with SDK 2.63.0 and newer, so a Java application that uses the class needs an event loop able to answer.